A leaked read credential should be unable to destroy anything. Claude Enterprise teams get that property by splitting a read-and-delete Compliance API workflow across two Compliance Access Keys: one holds the read scopes, and the other holds the power to erase user chats, files, projects, and code artifacts for good. Tools that only read, such as an eDiscovery tool that never deletes, go without that power. The scope being isolated is `delete:compliance_user_data`.